**A former tenant admin who cannot get an emailed sign-in link**

If someone in Claude for Government belongs to no organization yet and finds that requesting a sign-in link by email is no longer possible, the reason may be that their tenant admin role was taken away. The next time that person uses single sign-on, they are placed according to the sign-in routing rules, with the same treatment an ordinary member gets. Release 2026.09.15.1 established this result of removing a tenant admin.